Most requests to a restaurant inventory assistant are as small as "how many cases of lemons are left?", though a few involve reworking a week of supplier orders. Once a reminder to seek guidance went in, even the lemon question began consulting the expensive model.

This is the known trade-off of nudging with the advisor tool (beta, header `advisor-tool-2026-03-01`). The nudge is a user message reminding the executor, the fast working model, to call the stronger advisor model. It lifts the call rate, and trivially simple tasks can get pushed into a consult they don't need.

For a mixed workload, one option is delaying the nudge in the Python loop so two-turn tasks finish before it fires:

```python
NUDGE_TURN = 3  # default is 2
```

The alternative is gating it on a task-complexity signal the application already computes, so that only the harder requests get the reminder.